**Q: New to the Claude Python SDK here. Could someone show me a small request that has context editing turned on?**

Context editing is a beta, and its name is `context-management-2025-06-27`. Make the call through the `client.beta` namespace and put that name in the `betas` list. This example uses the model `claude-opus-5-6`:

```python
client = Anthropic()

response = client.beta.messages.create(
    model="claude-opus-5-6",
    max_tokens=1024,
    messages=[{"role": "user", "content": "Hello, Claude"}],
    betas=["context-management-2025-06-27"],
)

print(response.content)
```

Two details matter. The method is `client.beta.messages.create`, with `beta` in the path, and `betas` holds a list even when you enable a single feature. The Python SDK turns that list into the `anthropic-beta` HTTP header, so you don't write the header yourself.